**What's a safe shell sequence for pushing `claude-lock.json` back to `main` after `ant apply` runs in GitHub Actions? People merge often here.**

This sequence copes with a busy branch:

```bash
git diff --quiet claude-lock.json && exit 0
git config user.name "github-actions[bot]"
git config user.email "github-actions[bot]@users.noreply.github.com"
git commit -am "Update claude-lock.json [skip ci]"
git pull --rebase
git push
```

The first line ends the step early when the lockfile, which holds the IDs of your Claude API resources, didn't change. The rebase matters because `main` can move during the apply, and a plain push would then be rejected.

One precondition: these commands commit only a lockfile that Git already tracks. Run the first `ant apply` on your own machine and commit `claude-lock.json` before you turn the workflow on.